Residents of an apartment complex send messages through a tenant portal: a leaking tap, a noisy neighbor, thanks for the new bike racks. The portal's developer wants each message routed to a suitable queue automatically. Her current version searches for keywords such as "broken" and misfiles anything phrased differently.

Sorting content into categories that code can act on is a job for structured outputs on Claude Platform. She sends each message to Claude together with a JSON schema that lists the fields she needs, for example a category and a sentiment. The classification comes back as JSON that matches the schema, so the routing code reads the category field directly and picks the queue.

With the Python SDK, she defines those fields in a Pydantic model, passes it as `output_format` in `client.messages.parse()` using a supported model such as `claude-opus-5-6`, and reads the result from `response.parsed_output`.